Ingrid's team hosts its own sandbox for running sessions, and she has been asked to estimate the integration effort. She wonders whether she must write a loop that asks for new jobs and confirms each one it picks up.

She does not. The beta Environments API of the Claude platform has two endpoints that cover those steps, Poll for Work and Acknowledge Work:

```
GET  /v1/environments/{environment_id}/work/poll
POST /v1/environments/{environment_id}/work/{work_id}/ack
```

They orchestrate sessions with self-hosted sandbox environments. The pre-built environment worker provided in the SDKs and CLI calls them automatically, and they are documented as a reference, so developers do not need to invoke them directly. Ingrid's estimate can cover running that pre-built worker and leave out custom polling and acknowledgement code.